**Which models scan larger skills?**

*Q: I learned a while ago that only Opus 5.5 and Sonnet 5.5 can scan the bigger skills in Claude Desktop on third-party (3P). Still true?*

That holds only before Claude Desktop 19.56994.0. On those earlier versions, Claude Opus 5.5 and Claude Sonnet 5.5 are the only models that allow larger skills under skill scanning. From 19.56994.0, four models qualify, and the app prefers them in this order:

1. Claude Opus 5.6
2. Claude Opus 5.5
3. Claude Sonnet 5.6
4. Claude Sonnet 5.5

A larger skill is one with a text file over 100 KB or over 400 KB of text in total. If your model list has both Claude Opus 5.5 and Claude Sonnet 5.6, Claude Opus 5.5 is preferred.